**Q: My repository configures a custom git diff driver and textconv for some file types, yet Claude Code's `/diff` output doesn't seem to use them. Is my git config broken?**

This alone doesn't point to a broken config, because Claude Code ignores those settings on purpose in these views. Version 2.1.222 (August 4, 2026) changed three displays to use raw git blob content, that is, the file content as git stores it: the `/diff` view, the Remote Control workspace diff, and file-edit diffs in Claude Code on the web sessions. In all three, diff drivers and textconv configured in the workspace are disregarded, so the diff you see is built from the raw content and not from your converted version.